If your Claude organization's GitHub connector is off while you set up Claude Code's PR Steward for pull requests, the fix is to turn it on. The place to do that is **Organization settings > Connectors**, found at https://claude.ai/admin-settings/connectors. You can recognize this situation on the **Claude Ship** page by the message "The GitHub connector is not enabled for your organization."